The CLAUDE.md of Anthropic's single agent loop kit has a reporting rule that begins "Say what was actually run." It sets three duties for changes to the kit. A new live run goes in `examples/support-desk/example-run/` with its results as they came out, including the bad ones. The part of `README.md` titled "What has run on a real model" must be kept true. When a change was only checked offline, the pull request has to say so.